Two coworking-space operators each expose desk availability to Claude through an MCP server, which receives tool calls from Anthropic. The first server has no firewall or IP allowlist restricting who connects. The second rejects any address not on its allowlist, which holds only `160.79.104.0/21`.

The first operator doesn't need to change anything. Anthropic's outbound addresses, the fixed addresses it sends requests from, matter only when something restricts connections from Anthropic services such as MCP connectors.

The second operator's list is incomplete and should contain both IPv4 ranges:

```text
160.79.104.0/21
153.61.208.0/20
```

The `/20` contains two smaller ranges, `153.61.208.0/21` and `153.61.216.0/21`, and one rule for it covers both. The existing entry for `160.79.104.0/21` covers neither. Because all Anthropic customers share these addresses, the allowlist shouldn't be the server's only access control.